**Which EFS review sessions can delete, and are cases and responses sessions different?**

*The review role accepts three source identities. I figured `anthropic-efs-review-cases` only handles cases and `anthropic-efs-review-responses` only handles responses. Right?*

The names suggest that, but the policy doesn't separate those two. On the review role in the Enterprise Frontier Safeguards (EFS) CloudFormation template for a customer-held Amazon S3 bucket, the dividing line is removal. A source identity is the label naming a session's job, and `anthropic-efs-review-removal` is the only one able to delete. That identity's S3 actions are just two, `s3:ListBucketVersions` and `s3:DeleteObjectVersion`, covering `review-cases/`, `review-summaries/` and `review-notices/`.

Both `anthropic-efs-review-cases` and `anthropic-efs-review-responses` hold all the remaining grants. The read, write and object-listing statements simply exclude the removal identity:

```yaml
StringNotEquals:
  aws:SourceIdentity: anthropic-efs-review-removal
```